**Loading a long or occasional template only on demand in an Agent Skill**

Some output templates are lengthy, and some apply only to certain requests. An author of an Agent Skill who wants such a template to load just when it is required should keep it out of the main instruction file. The place for it is the skill's `assets/` directory, with a pointer to it written in `SKILL.md`, the file containing the skill's core instructions. Brief templates need no such separation and can be written directly inside `SKILL.md`.